**Starting Claude's reply for it while extended thinking is enabled**

*I'd like to end my request with a partial assistant message so the answer begins in my format. Extended thinking is on. Will the Claude API reject that combination?*

It won't reject it, but you lose the thinking. That partial assistant message is called a prefill, and it becomes the opening of the assistant turn in progress. Extended thinking (the fixed budget set with `budget_tokens`) needs that turn to start with a thinking block. When a prefill sits there instead, the Claude API serves the request with thinking off and returns no error. The only sign is a response without a thinking block. If you want the thinking, don't end the request with a prefill.